A learning and development manager is planning when to introduce an AI assistant to the whole workforce and wonders what early uptake looked like elsewhere. Smartsheet's rollout of Claude Enterprise, the Claude deployment it made available to every employee, offers a timeline. The company launched it company-wide on the same day as its fiscal year kickoff. On Day 1, 272 employees completed training. Within 2.5 weeks of the launch, 49% of the employee base was actively using the platform. The manager gets three reference points from this: a launch date that coincided with an existing company event, a headcount for first-day training, and an active-use share measured less than three weeks later.